**Q: Which repos can Claude Tag touch from a channel? Only the ones we granted?**

Mostly, with one exception. In an Anthropic-hosted environment, the GitHub proxy that carries a channel session's GitHub traffic limits three things to the repositories an admin granted to the channel:

- GitHub API requests
- source archive downloads
- anything in a private repository

For a repository the session doesn't have, the proxy refuses these. The exception is public code: git may still be able to clone a public repository that no admin granted, using no credential. An ungranted private repository is out of reach, but you shouldn't treat the grant list as a guaranteed block on cloning public ones.